**Our LLM gateway forwards everything untouched, so Claude Code should have every feature, right? Remote Control has disappeared, though.**

Forwarding everything isn't enough in this case. Through an LLM gateway, Claude Code generally has the features of the underlying provider that the gateway forwards to. The exception is features that Claude Code switches off itself. Any time `ANTHROPIC_BASE_URL` points at a host other than `api.anthropic.com`, Claude Code disables features such as Remote Control, regardless of what your gateway passes along.

Faithful forwarding does matter for other features. The Advisor, for example, works only if the gateway forwards requests intact. Note that the Advisor is deprecated and turns off starting in January 2027.